**List RBAC Roles (Claude API)**

List RBAC Roles is an endpoint in the beta organization API of the Claude API. It is called with an HTTP GET request and returns the RBAC (role-based access control) Roles that exist in the organization. The RBAC Roles API, which this endpoint belongs to, is available to Claude Enterprise organizations only.

```
GET /v1/organizations/rbac_roles
```